A developer building a code review bot on Claude Platform is estimating storage for a bucket in his own cloud account. He knows roughly how many requests the bot sends per day. What he lacks is the number of days that each request's encrypted record sits there.

The number comes from Enterprise Frontier Safeguards (EFS), a beta offering. EFS requires customer-owned storage for Sealed Safety Data, meaning prompts, responses, and model reasoning encrypted in Anthropic's format. On Claude Platform, the retention period for that data is up to 28 days, and the count starts when the request is sent.

Twenty-eight days is an upper limit on the retention period, so he uses it as the starting point of his estimate. If his bucket is on Amazon S3, he also allows for old versions and some objects that stay longer.